To keep every deck, doc and graphic on brand without a designer in the loop, a team needs to complete a single piece of setup, according to Anthropic. The company says this step makes each output follow the organization's brand guidelines, and it teaches the step in an on-demand webinar. The step is importing the company's design system into Claude Design, Anthropic's tool for building decks, one-pagers and prototypes.